**Discriminating cases as a cost lever**

Discriminating cases are the inputs with the most signal in an eval of a Claude-powered app, and keeping only the top K of them lowers a projected cost that is too high. The ranking uses signals from the pilot run: score variance across reps (repetitions), distance from the median, and judge disagreement. Cases that always pass or always fail say nothing from round to round. Two other levers exist alongside trimming: switching the judge, the model that grades, to a cheaper model, and caching more aggressively.